**I want Word reports that follow our company's own reporting method. One skill or two?**

Two, one of each type. Claude Managed Agents (beta) has pre-built Anthropic skills for common document tasks (PowerPoint, Excel, Word and PDF), referenced by name, so `docx` covers the Word side. Your reporting method belongs in a custom skill, which you create in your organization with the Skills API and reference by its `skill_id`, optionally with a `version`. In the Python SDK:

```python
agent = client.beta.agents.create(
    name="Report Agent",
    model="claude-opus-5-6",
    system="You write reports.",
    skills=[
        {"type": "anthropic", "skill_id": "docx"},
        {"type": "custom", "skill_id": "skill_abc123", "version": "latest"},
    ]
)
```

Replace `skill_abc123` with the ID that the Skills API gave your skill. An omitted `version` defaults to `"latest"` for both types.